**Worked Example: Matching Four Tasks to Claude Quickstarts Projects**

Suppose a developer has four tasks and looks through the anthropics/claude-quickstarts repository for a starting point for each.

**Task 1: let colleagues explore financial figures by asking questions.** The Financial Data Analyst fits. It analyzes financial data via chat and combines Claude with interactive data visualization.

**Task 2: put a research assistant in the team's Slack.** The developer picks Managed Agents: Chat SDK. As shipped it is a browser chat app powered by Claude Managed Agents and Vercel's Chat SDK, holding one persistent Managed Agents session per conversation. Its research analyst searches the web and streams a brief token by token while a live feed displays the tool calls. To reach Slack, the developer swaps the Chat SDK adapter and keeps the same handler. The same swap works for Teams, Discord, Telegram and WhatsApp.

**Task 3: get automated review on pull requests.** The Pull Request Review Crew can run from the command line or in GitHub Actions. For each change, the developer receives a risk rating and a single comment with the crew's fixes.

**Task 4: experiment with Claude controlling a desktop.** There are two candidates with different environments. The Computer Use Demo is containerized, supplies an environment and tools for desktop control, and supports the `computer_toolset_20260801` shape, where the model calls each computer action by name as a member tool. Computer Use Best Practices is a teaching-oriented reference agent native to macOS. It acts directly on the macOS desktop, so a developer who chooses it should follow the README's warning and run it in a VM.